HIPAA readiness and zero data retention (ZDR) protect Claude API data in different ways. HIPAA readiness does not require immediate deletion. It applies encryption, access controls, and audit logging that protect protected health information (PHI) throughout its lifecycle, a broader set of privacy and security safeguards than ZDR provides. If your organization handles PHI, HIPAA readiness is the arrangement to use, and ZDR is not needed in addition.